**My callbacks never fire in my Zoom Meeting SDK Windows app. I'm guessing the message loop is the first thing to check?**

That is the right first suspect. The `zoom-meeting-sdk-windows` skill, part of the partner-built Zoom plugin in Anthropic's knowledge-work-plugins repository, presents the Windows message loop as the #1 reason callbacks don't fire, and its guide is `troubleshooting/windows-message-loop.md`.

The skill considers the topic important enough to put in its three-step path for newcomers. First learn the SDK architecture pattern, which applies to all 35+ features. Next comes the authentication pattern, which gets a working bot joining meetings. Windows message loop handling is the third step.